Subtitle checks at a video streaming service are run by an agent, and a home-made counter kills the loop when spending passes a threshold. Editors then find a job that stopped between two fixes, with no note on which episodes were covered.

The model never knew that the end was near. A task budget tells it. With this beta feature, Claude receives a running countdown of the tokens left in the agentic loop. As the budget is consumed, it uses the countdown to prioritize work and finish gracefully, for example by summarizing findings or reporting progress, instead of cutting off mid-action.

For an agent on `claude-opus-5-6`, send the beta header `task-budgets-2026-03-13` and include:

```json
"output_config": {
  "task_budget": {"type": "tokens", "total": 64000}
}
```

The budget is advisory, and `total` covers thinking, tool calls, tool results and output.